**How big is Banner Health, and where does it operate?**

Banner Health is one of the largest nonprofit health systems in the United States. It runs 33 acute-care hospitals and 400 clinics, and it also operates a health plan with 1.2 million members. More than 55,000 people work for the organization. Its service area covers six states, which are Arizona, California, Colorado, Nebraska, Nevada and Wyoming, and across them it serves more than 3.5 million people. These figures come from Anthropic's customer case study on Banner Health, which describes the Claude-powered platform, BannerWise, that the health system built for its employees.